**Briefing: status and ground rules of the claude-plugins-community CI actions**

*Status.* According to its README, the GitHub repository anthropics/claude-plugins-community is deprecated and will be archived and then deleted. The README directs people to claude.ai/plugins to find plugins, and warns that plugins installed from this marketplace may stop loading and should be installed again from there.

*What the repository contains for CI.* Under `.github/actions` are three composite actions named `validate-plugins`, `bump-plugin-shas` and `scan-plugins`. They serve plugin marketplace CI and work together as one system, in the roles of gate, maintenance loop and policy layer respectively.

*What the actions have in common.* All three are bot-free. For safety predicates, meaning the host allowlist, the metacharacter blocklist and the quoting/`--` discipline, every action relies on one shared file, `validate-plugins/lib/common.sh`.

*What consumers are required to do.* A workflow that consumes any of these actions must pin its `uses:` line to a commit SHA. This is stated as a requirement ("Consumers MUST pin `uses:` to a commit SHA"), not as a suggestion.

*Where the details are documented.* Inputs and outputs appear in each action's own README. Guidance on SHA pinning appears in `validate-plugins/RELEASING.md`.